`anthropic_api_key` is the Claude Code Action input shown for the direct Anthropic API, which is the action's default authentication method. A workflow step uses `anthropics/claude-code-action@v1` and passes the input from the secret named `ANTHROPIC_API_KEY`. The comment `# ... other inputs` marks where the step's remaining inputs go.

```yaml
# For direct Anthropic API (default)
- uses: anthropics/claude-code-action@v1
  with:
    anthropic_api_key: ${{ secrets.ANTHROPIC_API_KEY }}
    # ... other inputs
```